**Q: I keep local copies of memory files and want to detect when they go stale. I assume I can hash my copy and compare it with what the Terraform data source reports, with no normalization surprises. True?**

True. Each item from the `anthropic_beta_bedrock_memories` data source in the Anthropic Terraform provider has `content_sha256`, the SHA-256 digest of the UTF-8 `content` bytes, written as 64 lowercase hex characters. The server applies no normalization, so a client can compute the same hash locally and use it for staleness checks. That hash also serves as the value for a `content_sha256` precondition on update. The field is always populated regardless of `view`, so the comparison works under the default `basic` view, where `content` itself is `null`.